# How to connect an additional Slack workspace to Claude Tag

Follow these steps when Claude Tag is already set up and you want `@Claude` to run in another Slack workspace. The link you create between that workspace and your Claude organization is called a pairing.

**Before you start.** Confirm that you are an Owner in your Claude organization. You must also be a Workspace Admin, or a Grid Org Admin, in the Slack workspace you are adding.

1. **Open the pairing dialog.** Go to **Claude's access > Channels > Slack** at `https://claude.ai/admin-settings/claude-tag/channels/slack`. On the **General** tab, find **Connected workspaces** and click **Connect new**.

2. **Ask Claude for a pairing code.** In a channel of the new workspace, send this message with nothing else in it:

   ```
   @Claude connect
   ```

   Post it as a new top-level message, or inside a thread where Claude isn't already working. Choose a channel that belongs only to the new workspace, since Claude can decline to reply in guest channels and shared channels.

3. **Paste the code.** Copy the code Claude sends you into the dialog.

4. **Complete the dialog.** After the code is accepted, click **Next** and go through the remaining steps. The last step has a **Launch Claude** button; click it.

**Check the result.** The workspace should now be listed under **Connected workspaces** with the status **Active**. It also gets its own row on the **Channels** tab.